The `session.error` branch of a loop reading `ant beta:sessions:events stream` should report the problem and continue. This applies to Claude Managed Agents sessions (beta) followed through Anthropic's `ant` CLI: the session may retry after the error, so further events can still arrive. The text to print comes from the event's `error.message` field, which the stream's `--transform` maps to a key named `err` through `err:error.message`. The branch contains no `break`:

```sh
session.error) printf '\n[Error: %s]\n' "$(jq -r '.err // "unknown"' <<<"$event")" ;;
```